Midway through adding Zoom video to a museum's Next.js site, Fiona hits a TypeScript complaint on the line that loads the video interface's stylesheet inside her component:

```typescript
await import('@zoom/videosdk-ui-toolkit/dist/videosdk-zoom-ui-toolkit.css');
```

The `ui-toolkit/web` skill in the partner-built Zoom plugin (anthropics/knowledge-work-plugins repository) anticipates this in its example for the Zoom Video SDK UI Toolkit, a prebuilt web video library. It offers two fixes for the case where TypeScript complains about CSS imports.

The first is to configure the app to allow CSS imports, for example with a global declaration:

```typescript
declare module "*.css";
```

The second is to stop importing the stylesheet inline in the component and import it from a global entrypoint instead, such as the Next.js layout or `_app`. Fiona can take either route: the first keeps her import where it is, and the second moves it out of the component.